Status 404 with `error.type` `not_found_error` always carries one and the same body on the Compliance API's Security posture endpoint, `GET /v1/compliance/organizations/{organization_id}/security_posture`, which returns an organization's evaluated security controls. The response therefore gives no hint about which cause applies, and a request to a path that does not exist receives that body too. Do not retry at once. Do not record the organization as free of failed controls either, because the 404 does not mean that.